Reviewing a pull request at a board-game publisher, a senior developer sees a small diff that swaps one Slack channel's IDs for another's. The author describes it as re-pointing Claude, with no effect on existing data.

The reviewer flags it. In Claude Tag's Terraform provider (the Claude Tag API is in beta, limited to Claude Enterprise organizations), changing `slack` on `anthropic_beta_claude_tag_slack_channel` replaces the resource, and two channels are affected. The old channel is removed from Claude Tag, irreversibly. The new channel, if it's already set up, is treated like any first apply: each of `enabled`, `instructions`, `model`, `environment_id` and `guest_policy` that the block omits gets cleared, and the stored values can't be recovered.

She asks the author to declare every setting that the new channel should have and to split the change into the three applies that a replacement takes.